**Q: Every other branch in my `run_tool` function unpacks the input with `**tool_input`. Same thing for the batch tool, right?**

No, the batch tool is the exception. In the Python example from the Claude Academy course "Claude with Amazon Bedrock", `run_tool` is the dispatcher that routes Claude's tool requests to functions, and the other tools get their input through the splat operator (`**`). The batch tool's handler, `run_batch`, receives `tool_input` directly:

```python
elif tool_name == "batch_tool":
    return run_batch(tool_input)
```

The reason is that `run_batch` needs to handle the raw input structure. It is defined as `def run_batch(tool_input):` and reads `tool_input["invocations"]` itself, looping over the list of tool calls that Claude bundled together and running each one.